Sofia, a data engineer at an energy company, wrote a small tool server that runs on her own laptop. Last month she could add it to Claude Desktop; this week a teammate cannot. She asks her administrator whether something changed for everyone.

The Claude Desktop "Allow local MCP servers" setting decides whether members may add MCP servers that run on their computer. The administrator can check the Claude Compliance API at `GET /v1/compliance/activities`, where `ClaudeOrganizationSettingsUpdated` activities list changed settings in `updates`:

```json
{
  "type": "claude_desktop_local_mcp_servers_disabled",
  "previous_value": false,
  "current_value": true
}
```

Because the type ends in `_disabled`, the value runs opposite to the switch. True means "Allow local MCP servers" is off, while false or null means it is on. An entry like this one shows the setting going from on to off.